To keep each privacy policy sweep limited to new files, Anthropic's privacy-legal plugin records when the last sweep happened. The record is the **Last policy sweep** entry, found under `## Outputs` in `~/.claude/plugins/config/claude-for-legal/privacy-legal/CLAUDE.md`. It is updated whenever a sweep runs, and the next run reads it and scans only outputs that are newer. The skill that maintains this entry is `policy-monitor` in the claude-for-legal repository, whose sweep compares a team's saved privacy work against the commitments in its current privacy policy.